**Limiting what a steered classifier answer can change**

A GitHub pull request can end up needing less approval than intended when its author's text steers a classifier. In Claude Approvals the exposure lies wherever the policy reads the answer: `reuse` conditions, and the `if` of a rule or an override. The safeguard is an unconditional rule that excludes authors on all paths, placed in a root policy file that you enforce:

```yaml
# .claude/approvals.yml
version: 1
rules:
  - purpose: "A change takes one person who isn't an author."
    paths: ["**"]
    nested: inherit
    verdict:
      claude: comments
      seats: [{ count: 1, from: [humans, "!pr/authors"] }]
    advisory: [claude/code_review]
```

On a fork's pull request, Approvals can miss who pushed. With an organization policy, this rule can replace even stricter organization rules that lack `nested: inherit`.